**Auto mode and destructive git commands (Claude Code 2.1.183)**

Auto mode in Claude Code, which reviews the agent's actions with a classifier, gained git safety checks in version 2.1.183. These destructive commands are blocked when the user didn't ask to discard local work:

```bash
git reset --hard
git checkout -- .
git clean -fd
git stash drop
```

A separate condition covers `git commit --amend`. Auto mode blocks it when the commit being amended wasn't made by the agent in the current session.